Interrupts keep working in one failure where messages don't. If a workspace disallows the inference geography of a Claude Managed Agents (beta) session with async tools, the developer can still interrupt the agent, but the API returns status 400 for a `user.message` event and possibly for an answer to a call. To clear the error, have the workspace allow that geography once more.